# Reference: version-dependent admin controls in Claude Code

Several administrator controls behave as intended only from a certain release onward.

| Product and version | What depends on it |
| :- | :- |
| Claude Code v2.1.212 | In earlier versions, only terminal logins applied `forceLoginMethod` or `forceLoginOrgUUID`. |
| Claude Code v2.1.273 or later | When an organization's **Plugins and skills** setting on claude.ai is turned off, Claude Code removes the skills and plugins it already synced, in addition to ending the sync. |
| Claude Code v2.1.285 or later | `allowedProviders`, set in endpoint-managed settings, limits the API providers a machine may use. |
| Claude Desktop v1.19367.0 or later | The `disableWslSessions` value under `HKLM\SOFTWARE\Policies\Claude` (`REG_SZ` `false` or `REG_DWORD` `0`) turns on WSL sessions on Windows devices detected as organization-managed, where they are off by default. |

**Reading the first row.** `forceLoginMethod` restricts login to a specific method, and its reach includes the VS Code extension, the Agent SDK, `claude setup-token`, and `/install-github-app`. A limit remains at the terminal's interactive login screen, reached by `/login` or first-run onboarding, where a `claudeai` or `console` value shouldn't be trusted to block other logins.

**Keeping Claude Code on a suitable version.** Managed settings, the organization's policy layer, include two kinds of version control. `minimumVersion` acts on auto-update and stops it from installing a release below the org-wide minimum. The pair `requiredMinimumVersion` and `requiredMaximumVersion` acts at launch: outside the org-approved range, Claude Code refuses to start. An administrator who depends on `allowedProviders` and wants older installs not to start would look to `requiredMinimumVersion`.